Which Claude Platform tool pairs commands with a directory structure? Commands alone do not settle the question, because the Text Editor tool has commands as well. The directory structure is the distinguishing detail, along with documented implementation patterns for developers who build on it. The tool that fits this description is the Memory tool.